**I bumped `requires-python` to 3.10 so we can adopt `anthropic` 1.x. That's the only place 3.9 lives, correct?**

Probably not. The `anthropic` Python SDK 1.x needs Python 3.10+, and a project's 3.9 floor (the oldest interpreter it declares or tests) can be recorded in several places:

- `requires-python = ">=3.9"`, which you have already handled
- trove classifiers in the package metadata
- a `3.9` entry in the CI matrix
- tox or nox environments
- a `python:3.9` base image

Search your manifests, CI config, `tox.ini`, `noxfile.py`, `.python-version` and `Dockerfile` for `3.9` and `py39`, then raise each one to 3.10 or newer. Dropping 3.9 is a decision for the project's owners, so propose the floor bump and the CI matrix edit as a separate, visible change.